**Full automation with the Claude Agent SDK**

Full automation in the Claude Agent SDK corresponds to a set of five tools: `Read`, `Edit`, `Bash`, `Glob` and `Grep`. It suits an agent that has to analyze code, change it and run commands in the terminal. This Python configuration pre-approves all five:

```python
options = ClaudeAgentOptions(
    allowed_tools=["Read", "Edit", "Bash", "Glob", "Grep"],
    permission_mode="acceptEdits",
)
```

Pre-approval does not block other tools, which the agent can call as the permission mode permits. Restricting the built-in tools to this set is done with the `tools` option.